Kenji manages a marketing team whose briefs are in Box, whose leads are in HubSpot and whose tasks are in Asana. Almost nothing is on his laptop, so pointing Claude at a local folder gives it little to work with.

Claude Cowork reaches that material through connectors, which link Claude to other apps. Cloud storage connectors cover documents that don't live on the local machine: SharePoint or OneDrive via Microsoft 365, Google Drive, and Box. CRM and project tool connectors include Notion, HubSpot, Salesforce, Asana, Linear and others. The right picks depend on what the team uses and where its real data lives.

If Kenji wants to begin with just one, he should choose the app holding most of his work context. For many users, email and cloud storage are the highest-value first connectors, which points him to Box.